More capability on turn six than on turn two can be obtained in two ways on the Claude API, and they treat the prompt cache differently. Handing turn six to another Claude model restarts the cache. Staying on the same model and letting it spend more tokens on that turn preserves the cached prefix. The second route is the better choice, and it is done with the per-message form of the effort setting, subject to that form's restrictions.